While drafting a newsletter piece on AI assistants, journalist Amara Okafor needs a short, accurate list of where information about real people could enter the material Claude learns from. So far she has only guesses gathered from friends.

Anthropic's Privacy Center, in its article for consumer products such as Claude Free, Pro and Max, names four sources of training data that may contain personal data:

1. Publicly available information via the Internet.
2. Datasets that Anthropic obtains under commercial agreements with third-party businesses.
3. Data that users or crowd workers provide.
4. Data that users allow Anthropic to use to improve Claude, such as their chats and coding sessions.

Amara can replace her guesses with these four items. The wording matters for her article: Anthropic says these sources may contain personal data, and the fourth category depends on the user having allowed that use.